When PollWork calls from a Claude Code self-hosted runner start failing, the counter `claude_code_self_hosted_runner_poll_errors_total` climbs. Any nonzero per-pod rate is picked up by this Prometheus query:

```
sum by (pod) (rate(claude_code_self_hosted_runner_poll_errors_total[5m])) > 0
```

Held `for: 2m` and labeled as a `warning`, the query forms the sample alert `ClaudeRunnerPollErrors`, whose values should be fitted to your fleet size and SLOs. The runner is the process that runs Claude Code cloud sessions on your own machines; Team and Enterprise plans can use self-hosted environments in public beta.